A head teacher has five minutes at a staff briefing to explain what a learning assistant for pupils is supposed to change. Anthropic's case study on RileyBot, a K-12 assistant powered by Claude, gives her five claimed results to read out. According to the case study, RileyBot with Claude increases student self-efficacy (a student's belief that they can manage a task) and confidence in learning. It reduces classroom disruption by helping students get unstuck quickly. It gives age-appropriate responses based on each student's learning needs. It makes AI interactions completely transparent to teachers and parents. And it maintains strict safety standards for K-12 students. She should present these as the case study's own description of RileyBot.